Screenwriters upload an entire season of scripts to a continuity checker, which reports contradictions between episodes. Its constants were tuned for Claude Opus 5: how much text fits in one request, how long a report may run, and how small a reusable prefix can be. The developer wonders which ones to change for Claude Fable 5.2.

None of the three limits changes. Claude Fable 5.2 has the same 1M token context window, the same maximum of 128k output tokens, and the same 512-token minimum for prompt caching. Mid-conversation system messages, the `role: "system"` messages sent partway through a conversation, carry over too.

The restrictions carry over as well: the limits that Claude Opus 5 places on prefill and on sampling parameters still hold on Claude Fable 5.2. If the checker ran with thinking disabled, its `max_tokens` value does need another look, because it covers thinking plus response text.